A Business Associate Agreement (BAA) between a company and Anthropic affects what the company's organization can use for Claude on Google Cloud's Agent Platform. If that agreement with Anthropic exists, the organization currently cannot get one beta offering on that platform. The unavailable offering is Enterprise Frontier Safeguards, abbreviated EFS, so the company should check for an Anthropic BAA before planning a setup.